**How do I tell a managed agent what finished work should look like?**

*I'm new to this. I'd like to hand the agent a deliverable, some criteria and a limit on attempts. Is there an event for that?*

Yes, Claude Managed Agents (beta) has the `user.define_outcome` event. It carries three fields besides its type: `description` states the outcome you want, `rubric` supplies the criteria, and `max_iterations` caps the iterations.

```json
{
  "type": "user.define_outcome",
  "description": "Build a DCF model for Costco in .xlsx",
  "rubric": { "type": "file", "file_id": "file_01..." },
  "max_iterations": 5
}
```

This example asks for a spreadsheet model, points to a rubric file by ID and allows five iterations. You must include `rubric`, whereas `max_iterations` defaults to 3.